The first CI run for a florist's delivery-chat agent ended with this message:

```text
cannot ask for confirmation without a terminal; re-run with --yes to apply, or --dry-run to see the plan only
```

`ant apply`, the CLI command (version 1.30.0 or later) that creates and updates Claude API resources from files, normally waits for someone to approve its plan. A CI runner has no terminal, so the command prints the plan and stops. The fix is to approve up front and name the project directory:

```bash
ant apply --yes .
```

The trailing `.` is easy to drop and it matters. A bare `ant apply --yes` reconciles just the files that `claude-lock.json`, the lockfile, already tracks. If the florist later merges a new agent file for holiday orders, the bare form skips it.